**`recordingStatusUpdateOne` and `recordingStatusUpdate`**

`recordingStatusUpdateOne` and `recordingStatusUpdate` are the operation IDs of the two recording-recovery operations in the Zoom Meetings API, per the reference in the partner-built Zoom plugin (anthropics/knowledge-work-plugins). Both use PUT on a path ending in `/status`. The first recovers a single recording and takes `meetingId` and `recordingId`. The second recovers meeting recordings and takes the meeting UUID.

```
PUT  /meetings/{meetingId}/recordings/{recordingId}/status   recordingStatusUpdateOne
PUT  /meetings/{meetingUUID}/recordings/status               recordingStatusUpdate
```